Kofi works on an online shop whose codebase already has helpers for prices and discounts. When he asks an AI assistant for a gift card feature out of the blue, he gets code in a different style that rebuilds things the project already does.

With Claude Code, the fix is to feed context in before asking for anything to be built. Kofi identifies the files in his codebase that are relevant to the gift card feature and asks Claude to read and analyze them first:

```
> Read the pricing.py and discounts.py files
```

Reading these files gives Claude examples of the shop's coding patterns and shows it existing functionality it can build upon. This is the first step of the recommended Claude Code workflow; after it, Kofi asks Claude to plan a solution and then to implement that plan.